Samuel's company runs Claude Code through Amazon Bedrock. When a call fails, he wants the server's own identifier for it, but events from several laptops show nothing in that field.

The attribute is `request_id` on Claude Code's OpenTelemetry events: the server-assigned ID of the API request. Claude Code reads it from the `request-id` response header, where it looks like `req_011...`. On a response without that header, as on Amazon Bedrock, the value comes from the `x-amzn-requestid` header instead. That second source requires Claude Code v2.1.282 or later, so Samuel checks whether those laptops need an upgrade.

When the response carries either header, `request_id` is present on `api_request`, `api_error`, `api_refusal`, `assistant_response`, `api_response_body`, `tool_result` and `tool_decision` events. A failure that produced no such response, such as a timeout, has no server ID to record.